**I've got our template file ready to go, and I'd like to have my answers lined up before I start. Besides the file, what will I be asked when I run ppt-template from the anthropics/financial-services repo?**

Expect two more questions. Before running the workflow that builds the skill, the ppt-template command in the financial-analysis plugin tells Claude to gather the company or template name and the primary use cases.

The name has a specific purpose: it is used to name the new PPT template skill. For use cases, the command offers pitch decks, board materials and client presentations as examples, and the list is open-ended, so a different kind of presentation is also a valid answer.